**Can I just flip on async tools for a client that already works?**

*Our Claude Managed Agents integration has been stable for a while. Async tools look like a free speedup: one extra field at session creation and done. Any catch?*

There are two. First, async tools, which let the agent keep working and answer messages while tool calls run, change how your client must answer those calls. Code written for sessions without them was built around different behavior, so leave the feature off for an existing client until that client has been updated for it. Second, they aren't necessarily free: async tools can add runtime and token cost. Do the client update before you add `async_tools` to your session creation, and account for the possible extra cost.